**What are the three arguments in `anthropic.NewToolResultBlock(block.ID, result, false)`? The trailing `false` puzzles me.**

They are the tool use ID, the content, and an `isError` boolean. This Claude Go SDK helper builds a `tool_result` block and returns it as a ready `ContentBlockParamUnion`. The first argument, `block.ID`, is the `tool_use_id` taken from the tool call you are answering. The second is a string holding your tool's output, so format numbers first. The third is `false` for a call that succeeded. Here `in` holds the decoded arguments of an addition tool:

```go
result := fmt.Sprintf("%d", in.A+in.B)
toolResults = append(toolResults,
    anthropic.NewToolResultBlock(block.ID, result, false))
```

Declare `toolResults` as `[]anthropic.ContentBlockParamUnion{}`, and the returned value appends to it with no further wrapping.